On Security posture responses, the Compliance API's `anthropic-ratelimit-requests-limit`, `anthropic-ratelimit-requests-remaining` and `anthropic-ratelimit-requests-reset` headers may describe either of two limits: the shared limit of 600 requests per minute for the parent organization, or the endpoint's own lower limit. When a limit refused the request, the headers describe that limit. When neither refused it, they describe whichever one has fewer requests left.